Nadia runs the MCP Inspector's web client on a shared jump host inside a corporate network. Outbound traffic must go through the company proxy, she wants a log she can search afterwards, and the machine should not try to launch a browser.

Environment variables of the MCP Inspector web backend handle all three needs. The standard `HTTPS_PROXY`, `HTTP_PROXY` and `NO_PROXY` variables route outbound MCP connections. `MCP_LOG_FILE` names a file to which the backend appends its structured log in JSON lines format. `MCP_AUTO_OPEN_ENABLED=false` stops the browser from opening at launch; left unset, the web client opens the UI when it starts.

```bash
HTTPS_PROXY="http://proxy.example.com:8080" \
NO_PROXY="localhost" \
MCP_LOG_FILE=./inspector.log \
MCP_AUTO_OPEN_ENABLED=false \
mcp-inspector --web
```

Because the log is appended, entries from earlier launches remain in `inspector.log`.